**Retrospective: thousands of identical agents behind one web endpoint**

Consider a ticket-triage service built on Claude Managed Agents with the Python SDK.

**What was observed.** Near-identical agent objects piled up with nothing using them, every request was slower than necessary, and prompt changes left no coherent version history.

**Cause.** The request handler called `agents.create()` and then `sessions.create()` for each ticket. An agent is a persistent, versioned resource, and creating one per request is an anti-pattern, as is creating one per cron tick or at the top of every script run. The pattern accumulates orphaned agent objects, pays create latency on each invocation and defeats the versioning model.

**Immediate repair.** Creation moved to one-time setup and the agent ID was persisted. Config, an environment variable and a database are all suitable places for it. The handler now starts only a session:

```python
session = client.beta.sessions.create(
    agent=AGENT_ID,
    environment_id=ENVIRONMENT_ID,
)
```

This follows the intended lifecycle of create once, run many, update in place. An edit to the system prompt becomes an update to the existing agent.

**Lasting repair.** Engineers edit the triage prompt by hand, so the team moved the agent and its environment (the template for container provisioning) into version-controlled files. They sync those files with `ant apply`, a command of the `ant` CLI that can be run manually or from CI. This is the recommended way to manage both resource types.

**What stayed available.** `agents.create()` is not forbidden. It is the in-code equivalent of a file synced with `ant apply`, and it is the right call when agents have to be provisioned programmatically. Files are preferred for anything a human maintains, which described this agent.